Memory stores are attachable to a Claude Managed Agents scheduled deployment (beta) even when it targets a self-hosted environment. The attachment has to be made through the API or the SDK, since the Claude Console deployment form does not currently offer memory stores for self-hosted environments. A self-hosted deployment also has a restriction: `file` and `github_repository` resources are unavailable to it, as they need a cloud environment.